**Q: I've never used Claude Tag, and I can't tell whether I should message Claude privately or ask in a channel. Does a course explain the difference?**

The opening part of "Introduction to Claude Tag", a Claude Academy course, is built around that choice. It is titled "Get started with Claude Tag" and has five lessons:

1. "Tag Claude to see what you can do"
2. "Claude in a DM"
3. "Claude in a public channel"
4. "Claude in a private channel"
5. "Pick the right place for the work"

You begin by tagging Claude, then look at three settings one at a time: the direct message (DM), the public channel and the private channel. The fifth lesson addresses your question most directly, since its subject is choosing where a piece of work belongs.